A developer named Tunde is designing a database table for an internal admin dashboard at a Claude Enterprise customer. He planned one row per employee ask, each keyed by a request ID, but he cannot find such an ID anywhere in the response he gets back.

In the beta Connectors API, available to Claude Enterprise organizations only, a Connector Request has no ID of its own. The `BetaConnectorRequest` object, whose `type` is `"connector_request"`, gathers the requests that the organization's current members made for one directory connector into a single object. It is addressed by `directory_connector.id`, the ID of the connector's listing in the directory.

Tunde should therefore keep one row per directory connector and key it on `directory_connector.id`. The same value goes into the path of `GET /v1/organizations/connector_requests/{directory_connector_id}` when he fetches the object again, with the header `anthropic-beta: ce-connectors-2026-09-16`.